**Q: I'm following the MCP Progressive Disclosure Working Group and don't want to miss overlapping work. Which other groups touch the same territory?**

Two Model Context Protocol groups are listed as related.

The **Tool Annotations IG** is one. Filtering and selecting primitives (Tools, Resources, Prompts, Tasks) by their annotations intersects with the question of how those primitives are organized and surfaced.

The **Skills Over MCP WG** is the other. It maintains the published Skills extension, and skill discovery and progressive disclosure overlap with grouping, one of the organization strategies that the Progressive Disclosure group supports through reference extensions.

Follow the first if your interest is annotation-driven selection, and the second if you care about how skills are found and revealed.